A developer may find that an MCP App's entry points and embedded websites work in Claude when tested through a custom connector, yet are absent for people who install the directory connector. One cause is the listing type. Opening the app from the **Artifacts** page (entry points) and loading the developer's own site in an `<iframe>` (embedded websites) both require a Verified listing, and a Community listing provides neither.